Volunteers at an astronomy club keep a Python script that publishes the monthly observing calendar. One of them wants it to add a friendly paragraph about each event, written by Claude, without hand-building web requests.

The Anthropic Python SDK, the client library for the Claude API, handles the request and includes streaming, retries and error handling. Install it first:

```bash
pip install anthropic
```

Then create a client and call `client.messages.create`:

```python
import anthropic

client = anthropic.Anthropic()
message = client.messages.create(
    model="claude-opus-5-6",
    max_tokens=1024,
    messages=[{"role": "user", "content": "Describe a meteor shower for first-time observers."}],
)
print(message.content)
```

The `model` argument selects Claude Opus 5.6, `max_tokens` is set to 1024, and `messages` is a list of dictionaries, each with a `role` and `content`. The reply is in `message.content`.